**When Claude Desktop rejects the status line key**

The status line in Claude Desktop on third-party (3P), a line of organization text above the message box, stays off until the `sessionStatusLine` key is set. If the app refuses that key, it refuses all of it, not just one field. To confirm a rejection, search `main.log` in the device's logs directory for the key name and look for `was not applied` or `Failed to parse managed config`. The second of these also explains the problem with the configuration.